**`accessed_at` on a preservation record: what does it timestamp? And is the schema different from access records?**

On a `cmek_preserve` event, `accessed_at` is the moment the content was preserved. The schema is the same. Access Transparency, Anthropic's audit record delivered on the Compliance API Activity Feed, gives preservation events exactly the fields of an `anthropic_access` event (the record of a human view by Anthropic personnel). Only `type` differs, so a single parser reads both. An abbreviated preservation event:

```json
{
  "id": "activity_01AbCdEfGhJkMnPqRsTuVwXy",
  "type": "cmek_preserve",
  "created_at": "2026-07-02T09:41:53.204118Z",
  "accessed_at": "2026-07-02T09:41:50.118764Z",
  "accessor_department": "Safeguards",
  "reason_code": "policy_violation_investigation"
}
```

In this example, the content was preserved at 09:41:50, and Anthropic recorded the event about three seconds later.